**Q: Claude Tag admin here. Where do I see our Slack connection, and can I reuse one channel's access setup elsewhere?**

The Claude Code 2.1.334 changelog lists additions for both. Claude Tag admin settings gained a Connected apps section at the top, which shows your Slack connection and has a button to manage it.

For reuse, the menu on Slack workspace and channel pages in Claude Tag admin settings now has "Copy settings to…". It shares the access bundles attached to that workspace or channel with other workspaces and channels. Open the page that has the bundles attached and choose the item from its menu.